**Tools and content blocks in the Anthropic Java SDK, May to September 2025**

A tool is a capability that Claude can call during a request, and several tools carry a date in their identifier that marks their version. The Anthropic Java SDK (anthropic-sdk-java) gained support for these versions one release at a time, so the identifier a program uses implies a starting SDK version.

Web access arrived in two steps. Version 1.4.0 (2025-05-07) added web search capabilities for the Claude API. Four months later, version 2.7.0 (2025-09-10) added the `web_fetch_20250910` tool.

The text editor tool appeared in two dated versions during this period. Release 2.1.0 (2025-06-11) supported `text_editor_20250429`, and release 2.3.0 (2025-08-05) supported `text_editor_20250728`. Release 2.1.0 also added `fine-grained-tool-streaming-2025-05-14`.

For code execution, version 2.6.0 (2025-09-02) added the `code-execution-2025-08-26` tool. Its identifier uses hyphens, whereas the text editor and web fetch identifiers use underscores.

The kinds of content the SDK could represent grew as well. Search Result Content Blocks were added in 2.2.0 (2025-07-18), and Documents in tool results followed in 2.7.0.

Those two releases also carried client changes. Version 2.2.0 introduced a `withOptions` method, per-endpoint base URL support and the global region endpoint for Vertex. Version 2.7.0 let the client authorize with Bedrock using API keys.

An application that combines web search, `text_editor_20250728`, `code-execution-2025-08-26` and `web_fetch_20250910` therefore first had all four available in 2.7.0.